Planning storage for a newly linked customer means deciding where each result of the code exchange goes. In Claude Platform's Linked billing beta, one value sits beside the customer's record so that you can end the link later: `connection_id`. The others are secrets: `access_token`, and, when your scope included `offline_access`, a `refresh_token` for obtaining new access tokens. Don't expect a field for the linked organization, because the response doesn't identify it.